Among Japan's first certified Amazon Bedrock resellers was NRI, as the description of its Code w/ Claude 2026 session, "How NRI picks models with business-task benchmarks: A continuous eval loop for enterprise adoption," reports. That description also credits NRI with having evaluated Claude's enterprise suitability from the earliest stages.